Following an acquisition, a customer-survey analytics product has to move from the Claude API to its new parent's cloud, and nobody has yet said which one. The developer's code branches on the reason Claude gives for declining a request, and she wants to know whether that logic will survive the move.

That reason is the refusal category, and it is stable on each of these platforms:

- Claude API
- Amazon Bedrock and Amazon Bedrock (bedrock-runtime)
- Claude Platform on AWS
- Claude Models on Google Cloud, both Anthropic managed and Google managed
- Microsoft Foundry

Supported models are Claude Fable 5.2, 5.1, and 5; Claude Mythos 5.2, 5.1, and 5; Claude Opus 5.6, 5.5, and 5; Claude Sonnet 5.6 and 5.5; and Claude Haiku 5.5. Each has its own safeguards, so if the move also changes the model, different categories may show up. Her code should handle every value.